**Q: Spellcheck stopped working in Claude Desktop on our Linux machines after an update. We have `disableNonessentialServices` on in our third-party deployment. Related?**

Yes. Claude Desktop v2.19675.0 (2026-10-01) changed what that setting does on Linux in third-party (3P) deployments: `disableNonessentialServices` began to skip the spellcheck dictionary download as well, and to turn spellcheck off. So missing spellcheck on Linux is the expected result with the setting on. The same release added the Linux spellcheck dictionary download to the Egress Requirements list, the list of outbound network access the app needs. If you want spellcheck on Linux, leave `disableNonessentialServices` off and consult that list when configuring your firewall for the download.